**When a new document format shows up at Alter Domus, I assume an engineer has to write a new extraction script?**

That assumption doesn't hold at Alter Domus. Its Claude-powered document processing engine uses Blueprints, definitions for each document type that say what to extract and how to validate it, and the operations teams own them. Those teams tune classification and extraction for the documents they know best, without writing code or waiting on engineering. A Blueprint that one team builds is shared with the rest. According to Anthropic's case study, a new document format is therefore handled as a configuration change, not as a script that someone has to write and maintain.